For an organization that uses a customer-managed encryption key (CMEK) on Claude Platform, a `cmek_preserve` event records a key movement. Access Transparency writes the event to the Compliance API Activity Feed when Anthropic preserves specific content beyond the standard retention window. The preserved content is re-encrypted outside the customer-managed key, which lets the investigation continue independent of that key. Everything else that is retained remains under the customer's key.